"We already signed their data protection paperwork, so aren't we covered for the AI features?" a department head asks the lawyer at an insurance brokerage. The AI addendum gap check in the vendor-ai-review skill, from Anthropic's claude-for-legal repository, says not entirely. A DPA, the agreement governing data protection obligations, does not address training on the customer's data, model change notification, liability for AI outputs, or incident notification for AI system failures. When a vendor has a DPA but no AI-specific addendum, the skill has Claude weigh the gap by the use case's tier, Standard, Elevated or High. The gap is acceptable at Standard tier and a blocker at Elevated or High tier. The recommendation is to request an AI addendum or, at minimum, to negotiate AI-specific terms into the next renewal.